**Worked example: bringing an existing website into tinydot with the Tinydot plugin**

Suppose a gardening club has a website hosted elsewhere, and a member wants to carry it into a tinydot site. The member has added Tinydot, a plugin from the Claude marketplace, and can match each stage of the job to one of its slash commands.

1. **Bring the material in.** The /import command imports an external website into a tinydot site, so it handles the move of the club's old site.

2. **See what is there.** Running /sites lists tinydot sites along with their URLs and page counts, which shows the member the address of each site and how many pages it holds.

3. **Check the content.** The /review command goes over site content looking for issues and improvements.

4. **Revise and add pages.** A page that already exists, such as a meeting schedule that needs new dates, is changed with /edit. A page that does not exist yet, such as a seed-swap announcement, is created with /draft.

5. **Adjust settings and look.** The /customize command changes a site's settings and appearance, and it works through two places. Menus, lists and pages are handled in settings.json. The colors of the site's template are handled in the frontmatter of the root index.md file, frontmatter being the metadata block at the top of a markdown file.

This order is one reasonable sequence for the club's job. Each command covers its own task: importing, listing, reviewing, editing, drafting or customizing.